`{"type": "adaptive"}` is the `thinking` value that replaces `{"type": "enabled", "budget_tokens": N}` when Messages API code moves to Claude Haiku 5.5. The old value, which set a token budget for reasoning, returns a 400 error on Claude Haiku 5.5. The same migration affects response handling: code that treats the first content block as the answer should choose blocks by their `type` instead.

```json
{
  "model": "claude-haiku-5-5",
  "max_tokens": 16000,
  "thinking": { "type": "adaptive" },
  "messages": [{ "role": "user", "content": "..." }]
}
```